**I'm adding Zoom cobrowsing to my app, and I assume the interface should react to events from the SDK as a session moves through its stages. Is that what the Zoom plugin for Claude suggests?**

Yes. The partner-built Zoom plugin, found in Anthropic's knowledge-work-plugins GitHub repository, includes a `cobrowse-sdk` skill with an example page titled Session Events (`skills/cobrowse-sdk/examples/session-events.md`). That page advises using the SDK's session events to track lifecycle transitions, meaning the points where a session changes from one stage to another, and then updating your application's UI to match. The page itself is short and lists no event names. For further detail it refers readers to two official references, labeled API and Features.